**What is the notebook-review.md file in the Claude Cookbooks repo for?**

It defines a review command. The file lives at `.claude/commands/notebook-review.md` in Anthropic's GitHub repository anthropics/claude-cookbooks, a collection of code and guides that help developers build with Claude. The `description` field in its frontmatter, the block of settings at the top of the file, reads "Comprehensive review of Jupyter notebooks and Python scripts". The body of the file then gives Claude its main instruction: review the specified Jupyter notebooks and Python scripts using the Notebook review skill. So the command covers both kinds of file, notebooks and plain Python scripts, and it names that skill as the means of doing the review.